The token bucket algorithm underlies the Claude API's rate limiting. Rate limits are the maximum requests per minute (RPM) and tokens per minute (TPM) that come with an organization's usage tier, and this algorithm is what the API uses to apply them. The Rate limits documentation at `https://platform.claude.com/docs/en/api/rate-limits` covers it in detail, along with usage tiers and requesting higher limits.